**Briefing: three Anthropic announcements on working with data in Claude**

Anthropic's Data and analytics resource collection on claude.com, which covers "Exploring, analyzing, and visualizing data with Claude," lists several product announcements. Three of them are summarized here.

**Computation.** The post "Introducing the analysis tool in Claude.ai" presented a feature through which Claude can write JavaScript code and run it directly in Claude.ai. According to Anthropic, this enables precise data analysis and real-time insights, with results that are mathematically accurate. The accuracy statement is Anthropic's own description of the tool.

**Whiteboards, sheets and data sharing.** A second post, "Introducing Claude Whiteboards, Claude Sheets, and Claude Data," named three products at once. Anthropic summarized them in a single sentence: "Now you can brainstorm on whiteboards, build sheets, and share data directly in Claude."

**Dashboards, animation and release status.** The third post, "Build live dashboards and animate explainers with Claude," carried two pieces of news about availability. Claude Dashboards and Claude Motion had entered beta. Docs, Slides, and Design had left beta and were on every Claude plan, and Anthropic named the Free plan explicitly as included.

The two halves of that third announcement should be kept apart. The statement about every plan, Free included, was made about Docs, Slides, and Design. Claude Dashboards and Claude Motion were described in the same post as beta products.